`xhigh` (extra high) and `high` are two levels of the effort parameter, which trades Claude's intelligence against token spend. On Claude Opus 4.8, `xhigh` is the best setting for most coding and agentic use cases and is the recommended starting point for them. `high` balances token usage and intelligence, and it serves as the minimum level to use for most intelligence-sensitive use cases.